Two agents share a workspace at a board-game publisher, both built with Claude Managed Agents on Claude Opus 5.6. One checks rulebooks for contradictions, and the other writes card flavor text. Per token, the rulebook agent's sessions cost about a tenth more, and nothing in the prompts explains it.

The place to look is each agent's model configuration. There, `inference_geo` pins the geography that serves model requests for sessions running that agent. When the pin is `"us"`, those model requests are priced at 1.1x the standard rate, the same multiplier that US-only inference carries in the Messages API. The rulebook agent has that pin. The flavor-text agent has none, so it follows the workspace's default inference geo, here `"global"`, which is billed at standard rates.

The pin can be overridden for an individual session at session creation.